Research, a feature of the Claude apps introduced on April 15, 2025, returns thorough answers that include easy-to-check citations, so that users can trust what Claude found. Anthropic says the feature delivers high-quality, comprehensive answers in minutes, which in its view makes it practical for the multiple research tasks a person handles during a workday. The company claims that this balance of speed and quality is what sets Research apart.